Ravi develops the customer portal for a car-rental company. He wants his own system to supply the code that links a renter with an agent, and he would rather install a package than load a hosted script.

Both goals lead to the same example in the zoom-cobrowse-sdk skill, a reference in the partner-built Zoom plugin in the anthropics/knowledge-work-plugins GitHub repository. For custom PIN codes in the Zoom Cobrowse SDK, the skill points to BYOP, short for Bring Your Own PIN, in `examples/byop-custom-pin.md`. It pairs that with the `enable_byop` part of its JWT authentication guide, `concepts/jwt-authentication.md`.

For integrating through npm rather than the CDN, the skill cites the BYOP example again, together with the npm integration part of `concepts/distribution-methods.md`. The overlap follows from how the skill describes BYOP mode: "Bring Your Own PIN with npm integration".